**My code checks chat tag values against our approved list, and it choked on one prefixed `anthropic:unknown`. API bug?**

It isn't a bug. The beta Usage and Cost Analytics API shows a `tags.claude_apps` value starting with `anthropic:unknown` when a member's Claude app sends a value that matches none of the tag's values. That explains why it isn't on your approved list.

You can trace it with a second request. Copy the text exactly as the row shows it and filter by that text. Then drop the tag from your grouping and group by `actor` in its place. The resulting rows tell you whom to ask for the value that the usage should have had.